An accountant building his first instruction folder for an agent has labeled it "Claude Month End Close" and wants to know whether that label is allowed. It breaks the rules for the `name` field in an Agent Skill's SKILL.md frontmatter, the YAML block at the top of the skill's one required file.

The name has a maximum of 64 characters and may use only lowercase letters, numbers, and hyphens, which rules out his capitals and spaces. It also can't contain XML tags or the reserved words "Anthropic" or "Claude," so his first word has to go. A name such as `month-end-close` satisfies every rule, as does the example in Anthropic's January 22, 2026 article on Agent Skills:

```
name: brand-style-guidelines
```